**`messages.stream` as a `with` block in Python**

`client.messages.stream(...)` in the Anthropic Python SDK is opened in a `with` statement and takes the usual `model`, `max_tokens` and `messages` arguments. The object that it yields has `text_stream`, which you loop over to get each piece of Claude's text. Printing with `end=""` and `flush=True` shows the pieces on one continuous line as they come in.

```python
import anthropic

client = anthropic.Anthropic()

with client.messages.stream(
    model="claude-opus-5-6",
    max_tokens=1024,
    messages=[{"role": "user", "content": "Hello"}],
) as stream:
    for text in stream.text_stream:
        print(text, end="", flush=True)
```